Deal history, recorded by date, target, value, type and rationale, is saved by the S&P Global plugin's tear-sheet skill only when the tear sheet is for investment banking/M&A or corporate development readers. It goes in `ma-activity.csv`, whose header is `date,target,deal_value,type,rationale,source`. Consensus figures by fiscal year are narrower still, since equity research is their sole audience. Those are kept in `consensus.csv`, headed `metric,fy_year,value,source`. Both files live in the skill's working directory, `/tmp/tear-sheet/`.